Moving between a university's Education account and an earlier Free, Pro, or Team account is possible for someone whose earlier account uses their university email and who has been added to the university's single sign-on (SSO) application. To change accounts, the Claude for Education user looks at the bottom left corner and clicks the profile icon marked with their initials.